**Can I strip Claude Code and Console activity out of our org's analytics and look only at API traffic?**

Use the `products[]` filter, which both Usage and Cost Analytics endpoints accept. Its values are `messages_api`, `message_batches_api` and `managed_agents_api`:

```
GET /v1/organizations/analytics/usage
  ?products[]=messages_api
  &products[]=message_batches_api
```

Apply the same filter to `GET /v1/organizations/analytics/cost` so that tokens and spend describe the same traffic. The filter keeps only rows attributed to the products you name. Rows with no product are left out, and so is traffic attributed to a different product. Run the query unfiltered as well and compare the two totals, so that you know how much the filter removed.